A link labeled "Download report" may redirect to a different server and end at an address with a signature in its query string. An application running the Claude API's browser use tool (`browser_toolset_20260801`) reports that last address, not the original link, and cleans it first. Query parameters that should stay out of Claude's context are removed, and the string is sanitized because a remote server supplied it. The same sanitizing applies before any filesystem path is built from it. The cleaned value goes in the `url` field of the `download_started` entry in `browser_state.state_changes`.